`x-ratelimit-requests` and `x-ratelimit-tokens` are the two headers in which the Claude API reports rate-limit ceilings to an OpenAI SDK client. The first holds the request limit and the second holds the token limit. They stand in for OpenAI's `x-ratelimit-limit-requests` and `x-ratelimit-limit-tokens`, which the OpenAI SDK compatibility layer (Anthropic's feature for calling Claude with an official OpenAI SDK) does not return. Any code that reads headers directly and looks for the OpenAI names has to be updated when its base URL moves to the Claude API.